A photographer redoing her portfolio site drafts a long request full of technical detail about how each element should be built. Halfway through, she wonders whether that much specification helps, and how to mention the one thing she does insist on: her brand's deep green.

The listing for the Flint plugin in the Claude plugin marketplace addresses this. For best results with Flint's AI website builder, it advises describing goals and intent rather than technical specifics, on the grounds that "Flint excels when given creative freedom."

That advice leaves room for firm requirements. The listing says users can state specific constraints when they have them, like colors or layout preferences, and can also provide code examples or reference materials. The photographer can therefore explain what the portfolio should achieve, name the green as a constraint, supply reference material if she has some, and leave the design and implementation to Flint.